Her team has moved off Bitbucket, so Elif wants the commands in Claude Code's sandbox cut off from it entirely. She blocked `bitbucket.org`, then noticed that Bitbucket Cloud's SSH host was not covered by her entry.

In Claude Code's `sandbox.network.deniedDomains` setting, which blocks outbound traffic from sandboxed commands to the listed domains, an entry for `bitbucket.org` doesn't block `ssh.bitbucket.org`. Blocking a domain and its subdomains takes two entries, the exact host and a wildcard:

```json
{
  "sandbox": {
    "network": {
      "deniedDomains": ["bitbucket.org", "*.bitbucket.org"]
    }
  }
}
```

If she writes a name with the trailing dot that marks a fully qualified domain name, the entry still works as expected: `example.com.` blocks the same connections as `example.com`.